A typo in `owner/repo` can look like a login problem when you add or update a Claude Code plugin marketplace from git. The same is true of a repository that does not exist or a private one you have no access to. Rule those out by loading the repository's URL in your browser or trying `git ls-remote <url>` at the terminal, and turn to credentials only if the repository proves right. All of these cases surface as `Failed to clone marketplace repository:` with `SSH authentication failed` or `HTTPS authentication failed` after it.